The "Share" button in Claude Sheets, Claude's built-in spreadsheet (beta on Pro, Max, Ultra, Team, and Enterprise plans), gives others access to a sheet, which starts private to you. Open the sheet and click it. People who have "Can edit" access can work alongside you and Claude. Some options, including comments, aren't available to people from outside your organization. With "Anyone with the link," the sheet opens only for people signed in to Claude, and they can only view it.